**Prerequisite knowledge for "Tool search with embeddings"**

"Tool search with embeddings", the Claude Cookbook recipe on scaling Claude to thousands of tools, expects two kinds of prior knowledge. The first is Python fundamentals, which means being comfortable with functions, dictionaries and basic data structures. The second is a basic understanding of Claude tool use, and the recipe recommends reading the Tool Use Guide first. Dictionaries matter in practice because each tool in the recipe's library is defined as one.